**Our EFS bucket shows nothing for Claude Opus 5.6 traffic sent via Amazon Bedrock. Is something misconfigured?**

Not necessarily. Enterprise Frontier Safeguards (EFS), which is in beta, normally writes Sealed Safety Data (prompts, responses, and model reasoning, encrypted in Anthropic's format) to a bucket that you own. On Amazon Bedrock, EFS might not write Claude Opus 5.6 data to that bucket. Bedrock also differs in a second way: eligible customers can qualify for Zero Data Retention (ZDR) on Claude Opus 5.6 with no bucket at all. Qualifying still matters, because Claude Opus 5.6 requires 30-day data retention unless your organization qualifies to use it with ZDR.